**Size and file-count limits on Plugins API uploads**

Plugins API uploads, which create a plugin or a version in a Claude Enterprise organization, have three bulk limits. The request body may be at most 200 MB, and a larger one returns `413` with the error type `request_too_large` instead of the `400` used for other upload rules. The uncompressed files together may total 200 MB. An upload may include 5,000 files, a limit that Anthropic can raise.